A student restarts a demo shop's server and notices that the shopping assistant still remembers things from before. She wants to find where that happens in the code. In the ACME retail example of Anthropic's anthropics/commerce-agents repository, the answer is in `api/main.py`, which holds the storefront's memory store. The store is backed by a file, `data/.memory-store.json`, and the storefront keeps its memory across restarts.

The same file has two other jobs: the product-detail enrichment and the route behind the add-to-cart button.

When she turns to the merchant portal, the app for store staff, and asks where the overview screen gets its content, she needs a different file. `api/merchant.py` supplies that overview's KPI trends and its insight cards.